**Where a Claude Code mod can draw in a fullscreen terminal session**

A Claude Code mod, a plugin with hook code, can add five things to a terminal session in fullscreen rendering:

- a pane, as a sidebar on the right
- a toast at the top right of the transcript
- a log line in the transcript
- a band above the prompt
- a status line under the prompt

It can also redraw messages, tool call rows, and the spinner. The prompt is the exception: it remains Claude Code's own. In a narrower terminal, the pane moves above the prompt.